`"direct"` and `"code_execution_20260120"` are caller values for the `allowed_callers` array of a Claude API tool definition, usable in any combination. `"direct"` means the model can call the tool itself in a `tool_use` block, and it is the default when the property is left out. `"code_execution_20260120"` means code running in a `code_execution_20260120` or later sandbox can call the tool. Listing both opens both routes:

```json
"allowed_callers": ["direct", "code_execution_20260120"]
```